# Self-test: interpreting Security posture results

Answer each question about Security posture activities in the Claude Compliance API Activity Feed, then compare with the key.

**Questions**

1. An activity shows `"control": "directory_sync_enabled"`, `"action": "attested"` and `"status": "accepted_risk"`. Is the control in place?
2. Did that control have an attestation just before this activity?
3. What does `created_at` mark in that activity?
4. How do `action` and `status` differ?
5. A request filtered to `org_security_control_attestation_updated` returns an empty `data` array. Should the integration treat it as a failure?
6. A new integration has no recorded start of a daily re-read (the once-a-day pass over the last 15 days). How far back may `created_at.gte` go, and what will it find?

**Key**

1. No. Accepted risk means that the control is absent and the organization accepts the risk. A control is one recommended setting or practice.
2. No. `attested` means that an attestation, a person's recorded statement about the control, was recorded where none existed.
3. The time at which the person attested.
4. `action` tells what happened to the attestation, and `status` gives the value that the attestation carries.
5. No. The response is valid, since the feed stays empty for this type until an attestation is made or changed. Check that the organization has these activities, have someone attest to a control, and retry after a while.
6. As far as the integration needs, because activities are kept for 6 years. It will find only changes made after the feed began recording Security posture activities for that organization.